Claude Opus 5.6, Claude Opus 5.5, Claude Opus 5, Claude Fable 5, Claude Mythos 5, Claude Fable 5.1, Claude Mythos 5.1, Claude Fable 5.2, Claude Mythos 5.2, Claude Sonnet 5.6, Claude Sonnet 5.5 and Claude Haiku 5.5 have a minimum cacheable prefix of 512 tokens for prompt caching. Below that length, a prefix marked with `cache_control` silently goes uncached. Check the prompt caching docs before relying on these values.